**Q: I'm just getting started with MCP and keep seeing the word "roots." What are they?**

In the Model Context Protocol (MCP), roots are a way to grant an MCP server access to specific files and folders on the user's local machine. One of their jobs is to act as a permission system, telling the server which files it can access. Their other job is to give Claude context for finding files: once Claude knows which directories are approved, it has somewhere to look for a file that the user mentions by name. The MCP SDK does not enforce root restrictions automatically, so the server developer has to implement the access check.